**We're planning a short maintenance window. Will Anthropic hold our organization webhook events and redeliver once we're back?**

Don't count on it. In the organization webhooks beta on the Claude API, a failed delivery is retried only a few times, spread over the next few minutes. When all of those attempts fail, Anthropic drops the event.

That means even brief downtime at your receiving URL can cost you events, and Anthropic won't tell you which ones were dropped. Plan a catch-up step for the end of the window: confirm that the endpoint's `state` is still `enabled`, then query the resources behind the events you use, such as your encryption keys or storage buckets.